**Offering a team-only model without breaking other developers**

Developers outside a team can see failing requests when a Claude apps gateway offers the built-in ID of a model that only that team's upstream has, since they may start on it by default. A team's upstream is an inference destination restricted by a `groups` list (Claude Code v2.1.314 or newer on all replicas). The way to expose such a model is a custom ID mapped solely to the team's upstream, defined in the `models` section of `gateway.yaml`.